`components/assistant-ui/`, `components/ui/`, `hooks/` and `lib/utils.ts` in the assistant-ui × Claude Managed Agents quickstart (anthropics/claude-quickstarts) are assistant-ui copy-in components. They are added with this command:

```
npx assistant-ui add ...
```

The project's convention is to regenerate them rather than edit them by hand. UI that belongs to the quickstart itself goes in `components/tool-uis/` and `app/`.